**Reading the proof response**

An insurance-quote app's developer has requested proof that event 41 is in her organization's record. Her hash calculation fails, and she suspects she is walking the list backward.

She called `GET /v1/compliance/transparency_log/inclusion` on the Compliance API, part of the Access Transparency transparency log (beta). The JSON reply has four fields:

| Field | Content |
| --- | --- |
| `type` | The constant `transparency_log_inclusion_proof` |
| `leaf_index` | The position she sent, repeated back |
| `hashes` | Base64 sibling hashes forming the audit path |
| `checkpoint` | The newest signed checkpoint |

The audit path starts at the leaf, meaning the event's entry in the Merkle tree, and climbs toward the root, so she processes `hashes` from the first element. She verifies against the `checkpoint` string in this same response. That signed note also supplies the tree size, which has no separate field.